A name alone, a server plus a name, or a server alone: these three combinations identify what a `tool_addition` or `tool_removal` block acts on in the Claude Messages API's beta mid-conversation tool changes. Giving `name` by itself identifies a tool declared in `tools`, and the type is `tool_reference`. Giving both `server_name` and `name` singles out one MCP connector tool, and the type is `mcp_tool_reference`. Giving only `server_name` covers an entire MCP toolset, and the type is `mcp_toolset_reference`. The chosen reference goes in the block's `tool` field.